**Letting Claude Code write the ZDR check while keeping customer names out**

Names of your customers and Anthropic's eligibility list must never be pasted into Claude Code, even when it is writing your zero data retention (ZDR) eligibility check for Claude Platform. The feature also depends on your setup: telemetry must be on, and Claude Code can't be running through a Claude apps gateway or a cloud platform. After `claude update`, open the repository that builds your requests and run:

```text
/claude-api customer-zdr-eligibility
```